# Reply to a colleague: why your first request was rejected

Hi Priya,

You marked all twelve tools in your Claude Messages API request with `defer_loading: true`, the setting that withholds a tool from the model until a `tool_addition` block in a system message surfaces it. The request to `claude-opus-5-6` came back with a 400, and the cause is that no tool in `tools` is non-deferred.

The API accepts an all-deferred array only when two things are true at once: the request sends the `inline-tools-2026-09-15` beta header, and `messages` contains a `tool_addition` block. Your opening request had no such block. I wouldn't rely on that exception anyway, because the first tool that you define by value (with its full definition inside the message) then costs one full prompt cache miss.

Leave one tool undeferred instead. A tool search tool counts, if that suits your design. With it in place, a tool defined later doesn't alter the start of the rendered prompt, the cache keeps hitting, and the appended system message is the only new input.

You also asked whether to move the other eleven out of `tools` and define each by value. Keep them where they are. You know them at the first request, so they stay declared and deferred, and you offer one when it's needed:

```json
{"role": "system", "content": [
  {"type": "tool_addition", "tool": {"type": "tool_reference", "name": "export_report"}}
]}
```

Save `tool_definition` for a tool that you couldn't have known about at the start, or one that changes later.

Your header list has both `inline-tools-2026-09-15` and `mid-conversation-tool-changes-2026-07-01`. You run on the Claude API, where the first one covers reference changes as well as by-value definitions, so the second can go. All of this is still beta.

Daniel